The `/resume` command was added to new SSH sessions on Amazon Bedrock in Claude Desktop v6.28899.6 (2026-11-20), for third-party (3P) deployments. It continues a Bedrock-only Claude Code terminal session that exists on the SSH host. The user enters it in the new SSH session:

```
/resume
```

When the command is used, the terminal session is copied from the host to the local computer.